Every month a finance analyst asks Bao, a backend developer at a consulting firm, how much one line of Claude agent work on Amazon Bedrock consumed. Bao has been estimating tokens from text length and counting web searches by hand.

Get Session Thread (Amazon Bedrock), the Claude API's beta Managed Agents endpoint `GET /anthropic/v1/sessions/{session_id}/threads/{thread_id}`, retrieves one execution thread of a session, and its example response has a `usage` object:

```json
"usage": {
  "active_seconds": 0,
  "cache_creation": {
    "ephemeral_1h_input_tokens": 0,
    "ephemeral_5m_input_tokens": 0
  },
  "cache_read_input_tokens": 0,
  "input_tokens": 0,
  "list_cost": {
    "amount": "2500",
    "currency": "USD"
  },
  "output_tokens": 0,
  "server_tool_use": {
    "web_fetch_requests": 0,
    "web_search_requests": 3
  }
}
```

Token counts sit in `input_tokens`, `output_tokens`, `cache_read_input_tokens` and `cache_creation`. Request counts for web fetch and web search sit in `server_tool_use`. Bao's parser treats `list_cost.amount` as a string, not a number, and keeps `currency` beside it.